Tracing a number back to its origin takes one click in this earnings preview. Values in the body link to numbered rows of an appendix table, where each row gives a Ref, a Fact, a Value and its Source & Derivation, under group headings such as Quarterly Financials and Valuation. The appendix itself states that every claim in the report is linked this way. A link and its target look like this:

```html
<a href="#ref-1" class="data-ref">$X.XX</a>
```

```html
<tr id="ref-1">
```

The scheme is defined in `report-template.md` of S&P Global's earnings-preview-beta skill.